An apartment-hunting agent on Claude Fable 5.1 makes many tool calls for listings, commute times, and rents. The front end shows canned captions such as "Still searching" that have little to do with the actual step. The team wants real status lines without putting the model's reasoning on screen.

On September 1, 2026, `thinking.display` gained a third value, `"updates"`, in beta. A request sends the `thinking-display-updates-2026-08-18` beta header and sets `thinking.display` to `"updates"`. Reasoning then comes back with an empty `thinking` field, as it does under `"omitted"`, while the short progress updates written between tool calls come back as text.

Claude Fable 5, Claude Fable 5.1, and Claude Mythos 5.1 write these updates. At most one `thinking` block comes before a tool call, so the interface has at most one such block to handle per step.